**Q: When I mark who a piece of MCP content is meant for, I have to pick either the user or the assistant, right? Mine is useful to both.**

You don't have to pick one. In the Model Context Protocol (MCP) 2026-07-28 schema, the `Annotations` type (optional hints a client can use to decide how objects are used or displayed) has an `audience` field. It describes the intended audience of an object or data, and it is an array of `Role` values rather than a single value. Multiple entries indicate content that is useful for multiple audiences:

```json
{ "audience": ["user", "assistant"] }
```

The field's type is `audience?: Role[]`, so it is optional and can also be omitted.